`claude mcp add-from-claude-desktop` imports Model Context Protocol (MCP) servers from Claude Desktop into Claude Code on macOS and WSL, and it preserves each server's Claude Desktop name as long as that name uses only letters, numbers, hyphens, and underscores. A name with any other character is reported and the server is skipped.

```bash
claude mcp add-from-claude-desktop
```

When Claude Code already has a server under the same name, the imported server receives a numerical suffix, for example `server_1`.